A property-management portal shows staff two buttons, Yes and No, whenever its Claude Managed Agents session stops to get permission for a tool call. The buttons are built, and the Java developer now has to carry the click back to the waiting agent.

The answer travels as a tool confirmation event, built in the Anthropic Java SDK with `BetaManagedAgentsUserToolConfirmationEventParams`. The builder takes `toolUseId`, which is the `id()` of the tool-use event that paused, and `result`, set to `Result.ALLOW` or `Result.DENY`. It is sent with the same `events().send` method under `client.beta()` that carries user messages:

```java
BiConsumer<String, Boolean> confirm = (toolUseId, allow) ->
    client.beta().sessions().events().send(session.id(), EventSendParams.builder()
        .addEvent(BetaManagedAgentsUserToolConfirmationEventParams.builder()
            .toolUseId(toolUseId)
            .result(allow
                ? BetaManagedAgentsUserToolConfirmationEventParams.Result.ALLOW
                : BetaManagedAgentsUserToolConfirmationEventParams.Result.DENY)
            .build())
        .build());
```

With `call` as the paused tool-use event, Yes runs `confirm.accept(call.id(), true)` and No runs `confirm.accept(call.id(), false)`.